**Q: Claude Code printed "1 skill or command name refused" when I launched it. What is it complaining about?**

That startup notice means Claude Code rejected the name of at least one skill or custom command. Depending on which name was rejected, the item either didn't load at all or loaded without its `name` field. The notice looks like this:

```text
1 skill or command name refused: run with --debug to see which ([names]), rename, then restart — a name may not hold hidden, direction-changing or blank-like characters, < or >, or be over 256 characters
```

Your name breaks one of three rules. It contains a hidden, direction-changing or blank-like character, it contains `<` or `>`, or it is longer than 256 characters.